**A colleague told me Anthropic's developer conference grew to three cities in 2026. Is that right, and which ones were they?**

Your colleague is right. On March 18, 2026, Anthropic announced that Code with Claude, its developer conference, would expand to three cities that spring: San Francisco, London and Tokyo. The announcement carried the title "Code with Claude comes to San Francisco, London, and Tokyo." Each city got its own date, with San Francisco set for May 6, London for May 19 and Tokyo for June 10, 2026. Anthropic described the conference as a full day built for developers and founders.